Fast mode on Claude Platform improves one speed measure: output tokens per second (OTPS), the rate at which a supported Claude model generates its response. It offers no benefit for time to first token (TTFT), the wait before the first token of output arrives. Fast mode is compatible with streaming messages, and streaming is where the higher OTPS is easiest to see.